**Summarizing is just housekeeping, so a compaction call can't be declined like a regular prompt, can it?**

It can. The summarization call behind on-demand compaction (Claude API beta, header `compact-2026-09-04`) runs under the same safeguards as any other request you send. When it is declined, the response is a 200 with empty `content` and `stop_reason` set to `"refusal"`, and `stop_details` identifies the policy category behind the decision.

The right move after a `"refusal"` is to continue the conversation without a summary. The same goes for `"end_turn"`, which on a compaction request means that the call returned no text. In both cases keep your existing message history as it is. You remain free to send another compaction request at a later point.